The full report viewer for `/claude-api hillclimb` evals of Claude apps picks a display method per attachment kind:

- `image` and `svg` render inline.
- `html` renders in a sandboxed, scrollable iframe.
- `pdf` opens in the browser's native viewer.
- `json` and `text` appear in a `<pre>` block.

Each of these comes with a Hide/Show toggle. Any other artifact, meaning the `file` kind used for formats such as docx and pptx, is shown as a download chip. The lite report renders none of these kinds.